The Mobile app restriction setting (Claude Team and Enterprise plans) shows blocked users a message instead of Claude. A blocked Claude Mobile app displays "Not available in this app" in place of the chat, and a mobile browser displays "Not available in a mobile browser." Claude Duet may show different wording. Users stay signed in, can log out, and can still use their personal account or switch to another organization. They aren't notified ahead of time, so admins should tell them before turning on a restriction.